Retention-policy expiry can remove a chat so that Anthropic's Compliance API answers reads with 404 `Chat conversation not found`. An integration that then searches the Activity Feed for a matching chat deletion event will come up empty. The gap is expected behavior: deletions performed by an organization's retention policy do not generate a `claude_chat_deleted` activity.